`e.type` inside an `except anthropic.APIStatusError as e:` clause lets one handler in the Claude API Python SDK classify errors by type name. `APIStatusError` covers non-2xx HTTP responses, and `e.type` is the API's error type string. Comparing it with `"rate_limit_error"` selects rate limiting, and comparing it with `"overloaded_error"` selects a temporarily overloaded API.

```python
try:
    msg = client.messages.create(...)
except anthropic.APIStatusError as e:
    if e.type == "rate_limit_error":
        ...  # handle rate limiting
    elif e.type == "overloaded_error":
        ...  # handle overload
```